`GET /api/v1/hosts` is the Datadog REST API endpoint that lists hosts, as documented in the endpoint reference of the `datadog-api` skill, part of the datadog plugin in Anthropic's claude-tag-plugins repository. It accepts seven parameters: `filter`, `sort_field`, `sort_dir`, `start`, `count`, `from` and `include_muted_hosts_data`. A companion endpoint, `GET /api/v1/hosts/totals`, returns the active and up host counts.

```
GET /api/v1/hosts
GET /api/v1/hosts/totals
```